A tenant says her landlord spent months terrorizing her with late-night threats, and a legal aid attorney must work out what has to be proved about the psychological harm. In Anthropic's litigation-legal plugin, the claim-chart skill supplies a template for intentional infliction of emotional distress under Restatement (Second) of Torts § 46. It has four baseline elements:

1. Extreme and outrageous conduct
2. Intent to cause, or reckless disregard of the probability of causing, severe emotional distress
3. Severe emotional distress
4. Actual and proximate causation

The second element can be met by intent or by reckless disregard, while the third separately requires that the distress be severe. These elements are not the controlling law. The attorney checks the jurisdiction's pattern jury instruction or statute, edits the list if it differs, and only then maps the tenant's evidence.